A sewing machine manufacturer's Claude support chatbot walks owners through rethreading and tension adjustments. Owners read the first steps, switch to the parts catalog to check a bobbin number, and come back to an empty chat panel. The text had been drawn on screen and kept nowhere.

An implementation of streaming, where the answer arrives progressively through the Anthropic Streaming API, has two separate duties once text starts to flow. One is display: each chunk of text is shown as it arrives, simulating real-time typing. The other is storage: the developer implements a mechanism that saves the full response, so that a user who navigates away and returns can view it. The manufacturer's developer has built the first and still needs the second, which puts the complete rethreading instructions back in front of the returning owner.